**We already run forms on Paperform and want automation through the Claude plugin. My understanding is that its workflows can start from things other than a form submission, such as a webhook. Correct?**

Yes. The `build-a-workflow` skill in the Paperform plugin for Claude builds a workflow in Stepper that acts on a trigger, meaning the event that sets the workflow running. The plugin's listing names four kinds of trigger: a new form submission, a schedule, a webhook or an app event. Your webhook case is covered, and so is a workflow that runs on a schedule. Besides building the workflow, the skill tests its steps, and it publishes the workflow after confirmation.